The data-visualization skill in the Data Analyst plugin (`data`) of Anthropic's anthropics/knowledge-work-plugins repository states its intended uses in the frontmatter, the metadata block at the top of its SKILL.md file. It is for building charts, choosing the right chart type for a dataset, creating publication-quality figures, or applying design principles like accessibility and color theory. The same block contains these two settings:

```
name: data-visualization
user-invocable: false
```